`migrate-gitlab-flags` is a skill in the Unleash Feature Flags plugin for Claude Code. It migrates a codebase from GitLab Feature Flags to a modern Unleash v8 server. Part of its work is taking an inventory of the flags and strategies. The plugin's other skill, `featureops`, handles managing flags with Unleash.